# How to Pick Up a Case from Its Communication Log

These steps are for a student inheriting a case in a clinic that uses Claude for Law School Clinics, the `legal-clinic` plugin from Anthropic's `anthropics/claude-for-legal` repository. The plugin keeps a running log of client contacts for every case.

**1. Find the case ID.** It appears in the intake record and as the `case_id` in `deadlines.yaml`. The log's folder name has to match that ID.

**2. Open the log.** Each case has exactly one folder, so the path is:

```
client-comms/[case-id]/log.md
```

**3. Scan the headings.** The template opens every entry with the date, time, direction and medium:

```markdown
## [YYYY-MM-DD HH:MM] — [in / out] — [medium]

**Who (student):** [name]
**Who (client side):** [client name, or third-party if call from opposing counsel/etc]
**Duration / length:** [10 min call | 3-paragraph email | 2-page letter]
```

These lines show which student handled the contact, who was on the other end and how long the exchange was. The other person may be a third party such as opposing counsel.

**4. Read the entries through.** According to the `client-comms/` README, the log lets an incoming student learn the client's story without interviewing the client again.

**5. Look for patterns.** The README says the log makes patterns visible, and it treats five voicemails unreturned over six weeks as a supervision flag.

**6. Go elsewhere for the rest.** Three kinds of material are absent from `client-comms/`. Substantive case analysis is in the intake, memo and status files. Document drafts are in separate case folders. Privileged attorney-only notes remain in whatever the clinic uses for internal case notes.